An online furniture retailer runs order-support agents on its own server. Its infrastructure engineer has been asked to let staff and backend jobs authenticate with company-issued tokens and wants to know the order of work.

Single sign-on for self-hosted Claude Managed Agents takes three steps with an OpenID Connect (OIDC) identity provider.

1. Register the server in the identity provider as an API. Give it an identifier such as `api://cma-server`, and have clients request tokens for that identifier.
2. Add an entry for the provider under `auth.issuers` in the server's settings file. The identifier from the first step goes in the entry's `audiences` list, which holds the values that a token's `aud` claim can carry.
3. Restart your servers, then check sign-in.

After the restart, a caller sends its token as `Authorization: Bearer <token>`, and the server logs `auth=oidc` for each request that a token authenticated.